Dolores runs a bakery and has a stack of applications for a morning baker. She keeps changing her mind about who looks best, because one day she cares about speed and the next day about a friendly cover letter. She wants one fixed standard.

The hiring-screener skill in Anthropic's Small Business plugin, kept in the GitHub repository anthropics/knowledge-work-plugins, supplies that standard through a rubric. The skill defines the rubric as the list of things the job actually requires. Everything downstream is measured against that list and nothing else. For Dolores, this means a pleasant cover letter earns nothing unless it shows evidence for something on the list, and every applicant is held to the same items. The plugin assists with small business workflows but does not provide HR advice, so she should review its output before using it.